Each shift at an appliance repair hotline begins with a sharp dip in the company's reserved Claude API input allowance, which then barely moves. The assistant stores a 10,000-token troubleshooting guide in the prompt cache and reuses it on later calls.

The pattern follows from how Anthropic counts input against Priority Tier capacity, the tokens per minute held under an existing commitment:

* Ordinary input: 1 token per token
* Cache write with a 5-minute TTL (time to live): 1.25 per token
* Cache write with a 1-hour TTL: 2.00 per token
* Cache read: 0.1 per token

Writing the guide counts as 12,500 tokens with the 5-minute TTL or 20,000 with the 1-hour TTL, while each later read counts as 1,000. These figures measure Priority Tier capacity use. Service tiers are legacy, and commitments are no longer sold.